Bluenote, a life sciences company that builds AI agents on Claude, has two headline results in Anthropic's customer case study about it. The first is that its Claude-powered agents accelerated the production of regulatory and compliance documents by 50-75%. The second concerns scientists, whom the agents enabled to parse complex protocols and execute their analyses 10x faster.